Splitting a Claude Enterprise organization's token usage by surface shows Claude in Slack as `claude-tag`, with a hyphen, and work Claude Security runs for the organization as `cc_security_autopatch`. Further values include `chat`, `cowork`, `chat_cowork_unified`, `claude_code`, `office_agent`, `claude_in_chrome`, `claude_design`, `claude_meetings` and `science`. Usage that matches no known surface can appear with null, and some of it is labeled "other". All of these are values of the `product` field, returned when `group_by[]=product` is sent to the legacy Claude API endpoint `GET /v1/organizations/analytics/usage_report` with a `read:analytics` key.